**Why check the stop reason before fetching tool results?**

*A reviewer flagged my Claude API code: I call `runner.generate_tool_call_response()` right after each streamed turn of the Python tool runner and check `stop_reason` afterwards. Does the order really matter?*

It matters because that method has side effects: it executes the tools. In the beta Python tool runner (`client.beta.messages.tool_runner(...)`), the call is allowed only for a turn whose `stop_reason` is `tool_use` or `pause_turn`. For any other value, end the loop immediately and never call it for that turn. Checking afterwards is too late, since the tools have already run.

```python
message = stream.get_final_message()
if message.stop_reason not in ("tool_use", "pause_turn"):
    break
tool_turn = runner.generate_tool_call_response()
```

On a paused turn there is no tool result, so expect `None` there and append nothing.